**`billing_policy` with `"self"` needs the beta header**

`billing_policy` selects who pays for a Claude API request in Linked billing, a beta feature of Claude Platform OAuth apps. Sending it requires the `user-profiles-billing-2026-10-01` beta header, even when `bill_to` is `"self"` and the app's operator pays. In the Python SDK, call `client.beta.messages.create` and pass the header value in `betas`:

```python
import anthropic

client = anthropic.Anthropic()

message = client.beta.messages.create(
    model="claude-opus-5-6",
    max_tokens=1024,
    messages=[{"role": "user", "content": "Hello, Claude"}],
    betas=["user-profiles-billing-2026-10-01"],
    user_profile_id="uprof_01HV9Z",
    billing_policy={"type": "billing_policy", "bill_to": "self"},
)
```